Oskar is adding an assistant to a clinic's shift-scheduling app, and staff keep asking it things like "who works tomorrow?". He has written a Python function that returns the present date and time, and he wants a full, working example of how to describe it to Claude.

He needs a tool schema, the specification Claude reads to learn when and how to call a function. In Python it is a dictionary:

```python
get_current_datetime_schema = {
    "name": "get_current_datetime",
    "description": "Returns the current date and time formatted according to the specified format",
    "input_schema": {
        "type": "object",
        "properties": {
            "date_format": {
                "type": "string",
                "description": "A string specifying the format of the returned datetime. Uses Python's strftime format codes.",
                "default": "%Y-%m-%d %H:%M:%S"
            }
        },
        "required": []
    }
}
```

All three parts of a Claude tool specification appear here. The `name` matches the function, the `description` says what it returns, and `input_schema` defines one string argument, `date_format`, in JSON Schema format.